A podcast network has designed an agent that turns each episode's transcript into show notes. The developer's own code calls every execution a "job", and she is looking for the matching idea on Claude Platform so she can trigger one whenever an episode is finished.

In Claude Managed Agents, each run of an agent is called a session. The agent config (tools, skills, model, system prompt) and the environment config (the sandbox) are the reusable parts that she defines ahead of time. A session is one actual run, started with `sessions.create()`.

For her network, twenty episodes handled as twenty runs means twenty sessions of the same show-notes agent. Anthropic runs the agent loop for each and provisions a sandboxed container per session for the agent's tools. Any credentials that the run needs also bind at session setup.